`palette(n, base)` is a chartkit primitive in the graphing skill, part of Anthropic's claude-tag-data-viz plugin, and it returns `n` colors for a chart.

```python
palette(n, base)
```

What it returns depends on `base`. Called with no base, it cycles through the default series. Given a hex color as the base, it builds a ramp from that color. Given a list, it cycles through the list. chartkit is the helper kit that the skill's chart scripts import as `ck`.